# How a Structured Output Run Ends in the Claude Agent SDK

Structured outputs in the Claude Agent SDK let a developer hand `query()` a JSON Schema, through `outputFormat` in TypeScript or `output_format` in Python, and receive validated data in the `structured_output` field of the result message. The SDK checks the agent's answer against the schema and re-prompts on a mismatch. That process does not always end with usable data.

The most familiar failure is an agent that cannot produce valid JSON matching the schema. Three situations typically lead there: the schema is too complex for the task, the task itself is ambiguous, or the agent reaches its retry limit while trying to correct validation errors.

A second kind of failure involves no validation problem at all. A model fallback can retract an output mid-stream after that output was already complete. When no retry replaces the retracted output, the run finishes with the same error that repeated validation failures produce.

The result message reports the outcome in its `subtype` field:

| Subtype | What it tells you |
| - | - |
| `success` | The run finished without an error subtype |
| `error_max_structured_output_retries` | Multiple attempts left no valid output, because of validation failures or a model-fallback retraction with no successful retry |

The meaning of `success` is narrower than its name suggests. It states only that no error subtype was reported, and it is no proof that the agent delivered an answer. An application should count the result as failed in either of two cases: the result's `is_error` field is `true`, or `structured_output` is absent. Usable data therefore needs three conditions together, namely a `success` subtype, an `is_error` value that is not `true`, and a `structured_output` value that is present.